**Q: How do I decide which technique to use when tools crowd my Claude agent's context? I keep finding different advice.**

Start by finding out where your tokens are going. Claude Platform has four approaches, and each targets a different kind of pressure:

- **Tool search** reduces the tool definitions loaded upfront.
- **Programmatic tool calling** reduces `tool_result` roundtrips, the back-and-forth of returning tool output.
- **Prompt caching** reduces the token cost of repeated tool definitions, though it leaves the token count in context unchanged.
- **Context editing** reduces old `tool_result` blocks in the conversation history.

The advice differs because the problems differ. An agent weighed down by schemas on its first turn needs tool search, while an agent buried in stale outputs late in a long conversation needs context editing.